**Q: In a Claude Message Batch, where do MCP servers, request metadata and output format settings go? And is there a cap on servers?**

All three are optional fields inside each request's `params` object in the beta `POST /v1/messages/batches` endpoint:

- `mcp_servers` is an array of the MCP servers to use in that request, with a maximum of 20 items.
- `metadata` is an object describing metadata about the request.
- `output_config` holds configuration options for the model's output, such as the output format.

For the output format, use `output_config.format`. The older `output_format` parameter is deprecated, has been replaced by `output_config.format`, and will be removed in a future release.